Marisol teaches third grade and has noticed colleagues drafting newsletters and lesson ideas with AI tools. She wants to get her bearings before trying it herself, but every guide she finds is aimed at software engineers or business teams. She would like something written for people who work in schools, with a clear beginning and end so she can plan it around her evenings.

Claude Academy offers a course that fits her role: "AI Fluency for pK–12 Educators." The title names its audience, educators from pre-kindergarten through grade 12, and the course consists of 10 lessons. To take it, Marisol goes to Claude Academy at academy.claude.com, opens the Courses listing and selects "AI Fluency for pK–12 Educators." With 10 lessons in total, she can decide to do two a week and finish in five weeks.